**Q: Taiwan government tenders and property data in Twinkle Hub: what's there, and how far back?**

Twinkle Hub, an open data service listed in the Claude marketplace, covers Taiwan procurement tenders and awards since 2015. Both the tenders and the awards are included.

For property, it covers three Taiwan real-estate registries: transaction, pre-sale and rental. The 2015 start date belongs to the procurement data. To see the period behind a particular answer, check the result itself, because the listing says that Twinkle Hub results carry the date range actually held.